**Reactivate** restores a deactivated account in the Claude government organization admin portal. On the **Users** page, turn on **Show deactivated** under **Filters**, then select **Reactivate** in the **…** menu on the user's card. The account keeps its role, such as User or Owner, but does not keep its seat tier, the setting that controls which Claude models the person can use and how much. If the menu says **Managed by your identity provider**, reactivate the user in the directory instead.